`version.UpdatedAt.Format(time.RFC3339)` renders the last-updated timestamp of one Claude Managed Agents agent version as a string in Go. The `version` value is an item yielded by `client.Beta.Agents.Versions.ListAutoPaging` in the Anthropic Go SDK's beta namespace. Its `UpdatedAt` field is a timestamp, which the `Format` call prepares for the `%s` verb. Its `Version` field is the integer version number and prints with `%d`.

```go
iter := client.Beta.Agents.Versions.ListAutoPaging(ctx, agent.ID, anthropic.BetaAgentVersionListParams{})
for iter.Next() {
    version := iter.Current()
    fmt.Printf("Version %d: %s\n", version.Version, version.UpdatedAt.Format(time.RFC3339))
}
if err := iter.Err(); err != nil {
    panic(err)
}
```